With a design review coming up, a project manager wants to sort a spreadsheet of candidates by score and send on the top few as the strongest. Binder Gauntlet's back-tests page, in Anthropic's life-sciences repository, advises against it. Its screen, the mean interface confidence (ipSAE) of three structure predictors, is for use as a floor-and-ceiling check. A design that scores with the negatives has failed. A design that scores with the binder anchors, natural and engineered PD-1 in the PD-L1 test, "has earned a look by a protein scientist, nothing more." Designs should not be ranked against one another by "strength" on this score. They should never be ranked against antibodies, because the screen missed three of the five antibody-derived binders tested and three of the four marketed ones.